The Code Review spend limit is the organization-wide monthly limit set for the Claude Code Review service at claude.ai/admin-settings/usage. When it runs out, reviews are skipped. It resets at the start of the next billing period, and raising it makes reviews resume sooner. The same page is where the organization's overall monthly spend limit for usage credits is raised and where usage credits are added.